Cards and bubbles in the Transcripts tab of the claude-api skill's full eval viewer are rendered from traces written by the eval runner's trace writer. Correctly formatted traces yield a collapsible card for the system prompt, distinct bubbles for user and assistant turns, and separate cards for tool calls and their results. A wrong format yields one giant blob, missing turns, or literal `{"type": "tool_use", ...}` JSON. The fix is to correct the trace writer and rebuild the report.